**Q: I've never published anything on Zoom's app store and my manager wants an outline of the whole process. What are the stages from start to finish?**

The Zoom plugin, a partner-built plugin in Anthropic's knowledge-work-plugins GitHub repository, lays out six steps for the Zoom App Marketplace in its Marketplace Publishing & ISV Guide:

1. **Development:** build the app and test it thoroughly.
2. **Submit for review:** do this in the Marketplace portal, at https://marketplace.zoom.us/.
3. **Review period:** this typically lasts 2-4 weeks.
4. **Address feedback:** fix any issues found.
5. **Approval:** the app goes live.
6. **Maintenance:** monitor, update and support the app.

Approval is the fifth step, so the outline should continue past launch into maintenance.